Filling in a PDF form from a Claude conversation involves reading the form's fields and updating their values. A plugin in the Claude marketplace has one tool for each of these: `read_form_fields` for the reading and `update_form_field_values` for the updating. This pair makes up the PDF form tools of the Nutrient PDF Editor plugin.